Inputs and outputs of an intercompany reconciliation in Claude Cowork share one location. The two entity subledger exports, the FX (foreign exchange) rate sheet, the journal entry template and the previous month's reconciliation go in, and the matched workbook and draft journal entries come back out alongside them. The user gathers those files together and directs Cowork to that location, known as the working folder.